**`CLAUDE_CODE_DISABLE_EXPERIMENTAL_BETAS`**

`CLAUDE_CODE_DISABLE_EXPERIMENTAL_BETAS` is an environment variable that stops Claude Code from sending pre-release capabilities and the `anthropic-beta` values that pair with them:

```bash
export CLAUDE_CODE_DISABLE_EXPERIMENTAL_BETAS=1
```

Have developers set it when an LLM gateway or its upstream rejects pre-release `anthropic-beta` values or their paired body fields and the gateway can't forward both halves, meaning the beta value and the field. It doesn't strip every `anthropic-beta` value; those for extended context, interleaved thinking and effort are among the ones that remain.